**Telling the server that your client can wait**

Kofi writes a desktop Model Context Protocol (MCP) client for accountants. His client can now poll for slow results, yet the ledger server never hands back anything to poll, and he suspects it doesn't know his client is able to.

Under the MCP Tasks extension in SEP-2663 (created 2026-04-27), a client announces support in its per-request capabilities, inside the request's `_meta`:

```jsonc
{
  // Other request parameters...
  "params": {
    "_meta": {
      "io.modelcontextprotocol/clientCapabilities": {
        "extensions": {
          "io.modelcontextprotocol/tasks": {},
        },
      },
    },
  },
}
```

This follows the updated capabilities form from SEP-2575 (Make MCP Stateless). The empty object is enough. Kofi adds it to each `tools/call` request, and the server may then return a task, a pollable record of ongoing work, when it chooses to. SEP-2663 is a historical record; the current MCP specification is authoritative.